**Besides lineage, SQL and glossary stuff, what other tools come with DataHub's MCP server?**

The DataHub plugin page in the Claude marketplace lists several more tools beyond those groups. Among them are get_entities, list_schema_fields, grep_documents, get_me and note_metadata_observation. They appear in the same tool list as the lineage tools (get_lineage, get_lineage_paths_between), the SQL tools (get_dataset_queries, draft_sql_for_tables) and the metadata-editing tools such as add_owners and add_tags. DataHub describes the server as a whole as giving AI agents the enterprise context they need to work with an organization's data.